The Claude Console's authentication history for Workload Identity Federation does not log every failed exchange. Requests rejected before the federation rule's organization is confirmed, which is the `400 invalid_request_error` family, create no entry, and their response messages state the problem directly. A missing entry means something different for a `401`: it usually indicates that Anthropic did not recognize the `federation_rule_id` sent in the request.